**Standing instructions that only sometimes take effect**

Fatima's museum-guide server asks the visitor app's model to describe exhibits. She wants every description written in a curator's voice, and she has noticed that her instruction seems to work in one app but not in another, with no error from either.

In Model Context Protocol (MCP) Sampling, the feature that lets servers request generations through a client, the optional `systemPrompt` field requests a specific system prompt:

```json
{ "systemPrompt": "You are a museum curator." }
```

It is a request and not a guarantee. The client may modify or ignore `systemPrompt` without telling the server, so both apps are behaving within the specification, and Fatima's server cannot count on the prompt being applied. Sampling is deprecated as of protocol version `2026-07-28`; existing implementations should migrate to direct LLM provider APIs, and new ones should not adopt it.